**What would it take to replay an agent's decision for an auditor?**

You need full provenance chains, which Anthropic's guide "Zero Trust for AI agents" describes as the Advanced tier of traceability. A provenance chain runs from input to output and includes the intermediate steps. The complete decision history is recorded, covering the context the agent retrieved, the outputs of its tools and its reasoning steps. This tier enables replay of agent decisions for audit and supports regulatory requirements for algorithmic explainability. It goes beyond the lower tiers, which use request IDs (Foundation) and distributed tracing across multi-agent workflows (Enterprise).